**The life of a file ID in the Claude Files API (C# SDK)**

A file ID is the handle that ties a stored file to the messages that use it. It passes through three stages: it is issued at upload, it is cited in requests, and, if the file was given an expiry, it eventually stops working.

*Issue.* `client.Files.Upload` sends the bytes and returns a `FileMetadata` object, and the `ID` property of that object holds the handle.

*Citation.* A Messages API request names the file instead of carrying it. The user turn's `Content` becomes a `List<ContentBlockParam>`, in which a `DocumentBlockParam` points at the PDF through a `FileDocumentSource` and a `TextBlockParam` holds the instruction.

```csharp
using System.Collections.Generic;
using System.IO;
using Anthropic;
using Anthropic.Core;
using Anthropic.Models.Files;
using Anthropic.Models.Messages;

AnthropicClient client = new();

FileMetadata meta = await client.Files.Upload(new FileUploadParams
{
    File = new BinaryContent
    {
        Stream = File.OpenRead("handbook.pdf"),
        FileName = "handbook.pdf",
        ContentType = new("application/pdf"),
    },
});

var message = await client.Messages.Create(new MessageCreateParams
{
    Model = "claude-opus-5-6",
    MaxTokens = 1024,
    Messages =
    [
        new UserMessageParam
        {
            Content = new List<ContentBlockParam>
            {
                new DocumentBlockParam { Source = new FileDocumentSource { FileID = meta.ID } },
                new TextBlockParam { Text = "List the main topics of this handbook." },
            },
        },
    ],
});
```

*End of use.* The handbook above was uploaded with no expiry. Had `FileUploadParams` included `ExpiresInSeconds`, a countdown would have begun at the moment of upload. The permitted values are whole seconds between 3,600 and 7,776,000, which is one hour to 90 days, and the choice is fixed once the upload is made. After that time passes, the same request to `claude-opus-5-6` fails, because a message cannot reference an expired file. An application that stores IDs for later use therefore has to know how long each one remains good.